An AI agent calling a database or API has to prove who it is, and the minimum acceptable way to do so, in Anthropic's view, is with tokens that expire within minutes and renew automatically without human intervention. An identity provider issues them, using OAuth 2.0 or a similar token-based scheme, and no credential is ever written into code or configuration files. These requirements make up the Foundation tier for service authentication in Anthropic's guide "Zero Trust for AI agents", where Foundation is the entry level of three tiers.